A status light in a developer's terminal dashboard turns green whenever port 8400 accepts a connection. She builds a parking-appeal letter drafter on a local agent server and would like the light to mean something more precise.

A self-hosted Claude Managed Agents server reports its own state at `/cma-server/readyz`. On the Docker Compose stack, the check is:

```bash
curl -s http://127.0.0.1:8400/cma-server/readyz
```

Her light can map the answers to colors:

- `"status":"ready"` means the server is ready, so green.
- `"status":"degraded"` right after start can last a few seconds while the first checks run, so amber and ask again.
- `degraded` that persists, or `"status":"not_ready"`, calls for troubleshooting, so red.

Timing is what separates the two `degraded` cases. The dashboard should tolerate the status briefly after a start and flag it only when it stays.